One HTTP 400 message from the Claude API names the `between_tools` type directly:

```text
"thinking.type.between_tools" is not supported for this model.
```

It means the request sent `"between_tools"` to a model other than Claude Sonnet 5.5, the only model that accepts it. Replace the value with a thinking type that the target model takes. When the target is Claude Sonnet 5.6, the text continues with the advice for models that always think: use `"thinking.type.adaptive"`, and set `"output_config.effort"` to `"low"` to minimize thinking.